**Q: What should I reset in Claude for Outlook before passing my workstation to someone else?**

Approvals are saved on the device and survive sign-out, so go through these first:

1. In Settings, turn off "Always allow mailbox search". Only the mailbox search approval is cleared by this.
2. Open the permission mode menu, found in the row with the + button at the message box, and select "Ask before edits".
3. Select +, then "Connectors", and switch off every connector you allowed. A connector's "Always allow" choice is kept and returns if someone switches it back on.
4. If you chose "Always allow on this device" on the card about working across your open Office apps, turn off "Let Claude work across files" in Settings. Claude asks again once someone turns that setting back on.